**Q: Windows user here. The examples I've seen point at a `.sh` file. How do I get Claude Code to run a PowerShell script when an MCP server asks a question?**

Register a command hook for the `Elicitation` event, which fires when an MCP server requests user input. Set `command` to `powershell.exe`, pass the script through `args`, and use the MCP server name as the matcher:

```json
{
  "hooks": {
    "Elicitation": [
      {
        "matcher": "issue-tracker",
        "hooks": [
          {
            "type": "command",
            "command": "powershell.exe",
            "args": [
              "-NoProfile",
              "-ExecutionPolicy",
              "Bypass",
              "-File",
              "${CLAUDE_PROJECT_DIR}/.claude/hooks/answer-project-key.ps1"
            ]
          }
        ]
      }
    ]
  }
}
```

Here `issue-tracker` is the server whose requests trigger the hook. Save the script itself in your project at `.claude/hooks/answer-project-key.ps1`, the path given after `-File`.